The boundary arm of Anthropic's August 24, 2026 triage-agent test on Claude Sonnet 5 (5-minute cache) switched from low to default effort and added a tool on the first request after the first compaction, the summary of earlier context. Its prompt cache re-write cost came within $0.01 USD of the arm that changed nothing. Its lower total, $0.75 USD against $0.81 USD per session, was not a caching gain. It reflected the low-effort requests before the switch and the second compactions that two no-change sessions ran near the end.